**Q: Am I right that Anthropic pitches its commerce agents as something a retailer could launch in time for this year's holiday season?**

Yes, that is the pitch. Anthropic's Claude for commerce page on claude.com says companies can fork the repo and choose their agent type, their industry, and how to build. It says they can then go live before code freeze to capture the year's holiday traffic in weeks. The repo in question is Anthropic's open blueprint for commerce agents on Claude, which includes consumer and merchant agents. The timeline of weeks is Anthropic's claim, and the blueprint is a reference implementation, not a supported product.